`assessment` and `combined_assessment` are two verdict fields inside the `scan` snapshot of a `claude_plugin_security_scan_override_updated` activity in the Claude Compliance API. `assessment` is the Anthropic security scan's own verdict on the plugin version. `combined_assessment` is the overall verdict and is never less strict than `assessment`. Each takes `fail`, `pass`, `unknown`, `unspecified` or `warn`. From least to most strict, the order is pass, warn, unknown, fail.

```json
{
  "scan": {
    "assessment": "pass",
    "combined_assessment": "warn"
  }
}
```

The fragment leaves out the snapshot's other fields.